**Output format of performance-optimization.md**

`performance-optimization.md`, the example Claude Code slash command in Anthropic's CLAUDE.md guide, fixes how Claude reports findings. Each issue gets seven parts, and separate instructions cover code that is already well optimized: confirm that, list good practices, note small gains.

```markdown
For each issue identified:
1. **Issue**: Describe the performance problem
2. **Location**: Specify file/function/line numbers
3. **Impact**: Rate severity (Critical/High/Medium/Low) and explain expected performance degradation
4. **Current Complexity**: Include time/space complexity where applicable
5. **Recommendation**: Provide specific optimization strategy
6. **Code Example**: Show optimized version when possible
7. **Expected Improvement**: Quantify performance gains if measurable

If code is well-optimized:
- Confirm optimization status
- List performance best practices properly implemented
- Note any minor improvements possible
```